**Q: Can I pin the Auto mode safety classifier to a single model in Claude Desktop on 3P?**

Yes, for the built-in check. Set `autoModeClassifierModel` to a model that your provider serves, such as Claude Sonnet 5, and Claude Code's built-in Auto mode safety check stays on that model for tasks and for Code sessions. Without it, the check defaults to Claude Sonnet 5 but can use the session's own model in some cases.

Keep the limits in mind. The key has no influence on reviews that your model provider performs itself. Picking a weaker model may let through actions that the default would block. And once the built-in check ends for all organizations, the key has no effect in Claude Desktop 19.9903.1 or later.